**Do I have to throw the session away when a web search or web fetch setting goes invalid in Managed Agents?**

You can keep it. In Claude Managed Agents (beta), a session that finds a previously accepted `web_search` or `web_fetch` setting invalid emits `session.error` and returns to `idle` without retrying. Three steps get it going again:

1. Update the session's tools so that the bad setting is corrected for this session.
2. Update the agent with the same correction, so that new sessions begin with the fixed configuration.
3. Send a new `user.message`.

Step 2 is the easy one to forget, because it concerns future sessions and not the one in front of you. Step 3 is needed because the idle session doesn't try again by itself.